**I'm building an MCP server that uses OAuth. How does Claude Code work out where my authorization server is?**

Claude Code 2.1.85, released March 26, 2026, made MCP OAuth follow RFC 9728 Protected Resource Metadata discovery to find the authorization server. MCP is the Model Context Protocol, and RFC 9728 is the specification that defines Protected Resource Metadata.

For a server author, RFC 9728 is therefore the discovery standard to read when you want Claude Code to locate your authorization server. The behavior arrived in 2.1.85, so if a tester reports a discovery problem, have them run `claude --version` and check whether their install predates that release.